`max_tokens=2048` is the output limit on each Claude Haiku 5.5 extraction call in the Python code of the Claude Cookbook recipe "Using Haiku as a sub-agent":

```python
MODEL_NAME = "claude-haiku-5-5"
response = client.messages.create(model=MODEL_NAME, max_tokens=2048, messages=messages)
```

In the sample output produced with this setting, the report for Apple's Q4 FY23 PDF breaks off mid-sentence just as the Gross Margin Analysis in section 6, Supplementary Context, begins. As a result, the gross margin figures and the closing summary requested by the prompt are both missing from that report.